`workflows` inside a `multiagent_20261001` configuration controls dynamic workflows in Claude Managed Agents (beta). They are on unless the value is `{"type": "disabled"}`, and every team should keep them on for jobs such as reviewing hundreds of documents, cross-checking many sources or repeating one step across many items. The exceptions are a user who said not to use workflows or asked to keep the agent's cost down. The coordinator's `system` prompt should say which tasks start a workflow run. In the Python SDK:

```python
multiagent={"type": "multiagent_20261001",
            "subagents": {"type": "enabled", "predefined_agents": [{"type": "self"}]},
            "workflows": {"type": "enabled"}}
```